"The subtitle job runs all night, and SPIRE's tokens last five minutes by default. Won't it fail after the first episode?" A reviewer at a streaming service left that comment on a translation worker that calls the Claude API through Workload Identity Federation.

The comment assumes that the JWT-SVID, the workload's signed SPIFFE identity token, is read once at startup. The Anthropic SDK instead gets a current one for each token exchange. In file mode, it rereads the path in `ANTHROPIC_IDENTITY_TOKEN_FILE` at every exchange and so picks up the most recently rotated SVID that spiffe-helper wrote. In token provider mode, it calls the provider ahead of every exchange, so the worker presents an unexpired SVID.

The Anthropic access token that the exchange returns is also refreshed by the SDK automatically. The worker needs no refresh code of its own.